`sandbox.network.httpProxyPort`, `sandbox.network.socksProxyPort` and `sandbox.network.tlsTerminate` are proxy settings for the Claude Code sandbox, which isolates Bash commands. `httpProxyPort` routes sandbox HTTP traffic through your own proxy, and `socksProxyPort` does the same for SOCKS traffic. Those two can go in any settings file. `tlsTerminate` has the sandbox proxy terminate TLS so that it can read HTTPS requests, and it is limited to user or managed settings.